**Q:** Hand-written Python poller for Claude Managed Agents events. It runs in a CI job and has to quit after five minutes. Which HTTP client setting does that?

**A:** The read timeouts in `requests` and `httpx` won't do it. Settings such as `timeout=(5, 60)` and `httpx.Timeout(120)` are per chunk and reset on every byte, so a trickling response never trips them. Enforce the wall-clock deadline in your own code, in one of two ways.

Track `time.monotonic()` at the loop level and bail out explicitly:

```python
import time

deadline = time.monotonic() + 300
while not finished():
    if time.monotonic() > deadline:
        raise TimeoutError("polling deadline reached")
    poll_once()
```

Or, in async code, wrap the call:

```python
await asyncio.wait_for(poll_until_done(), timeout=300)
```

The functions `finished`, `poll_once` and `poll_until_done` are yours to write. Where you can, poll with the SDK's `client.beta.sessions.events.list` instead of raw HTTP.